An attorney at a small wealth management firm is reading a contributor agreement for a colleague. His question is whether the colleague would be promising that submitted work is fit for use or free of infringement under the warranty terms.

The document is the Claude for Financial Advisors Individual Contributor License Agreement v2.2, made with Anthropic, PBC. Under Section 6, contributors provide their Contributions, meaning the original work they intentionally submit, on an "AS IS" basis, without warranties or conditions of any kind, either express or implied. The disclaimer names, without limitation, warranties or conditions of title, non-infringement, merchantability, or fitness for a particular purpose.

The attorney should note the condition that opens the sentence: the disclaimer applies "Unless required by applicable law or agreed to in writing." Section 5 still has the contributor represent that each Contribution is their original creation.